"A machine caller with a deadline" is one of the application kinds for which the `/claude-api latency-optimize` workflow has a default wait. For such a caller of a Claude application, the wait that usually matters is the whole call, taken at a high percentile and compared with the deadline. High percentiles describe slow requests: p90 is the slowest 1 in 10, and p99 is the slowest 1 in 100.